# When a `claude -p` run ends: background work at exit

`claude -p` runs Claude Code non-interactively, and the process does not always exit with Claude's first answer. Once Claude has finished its turn and stdin has closed, the run can stay open for background work that Claude started.

A default cap limits that wait. Ten minutes after Claude's most recent turn, Claude Code stops background work and discards its partial results. The environment variable `CLAUDE_CODE_PRINT_BG_WAIT_CEILING_MS` sets a different cap in milliseconds, and the value `0` removes it.

Each kind of work relates to the cap differently:

- **Background commands from the main conversation**, such as a dev server or a watch build, hold the run until the command exits or reaches its time limit. The cap doesn't end the wait while the command is running. Afterwards Claude takes one more turn with the outcome.
- **Background subagents and workflows** hold the run until each one finishes or the cap ends the wait.
- **Monitor watches** hold the run until the watch times out or the cap is reached, whichever happens first. A watch times out five minutes after Claude starts it by default, and Claude keeps responding to its reports in the meantime.
- **Self-paced `/loop` wakeups**, which Claude schedules itself, are each awaited when the run uses the default `--input-format text`. They continue until the loop ends, even beyond ten minutes.

Two situations therefore let work continue past the default cap: a running background command from the main conversation, and a pending self-paced `/loop` wakeup. To keep other background work capped while a wakeup is pending, set the variable explicitly, for example to `600000` for 10 minutes.